A technical writer named Tomasz keeps noticing outdated pages while he learns the Model Context Protocol (MCP). He fixes them one at a time and has begun drafting a beginner's tutorial, but he wonders whether a writer can ever move up in a project full of engineers.

The MCP Contributor Ladder, set out in SEP-2148 (created 2026-01-15, status Final), names documentation as a recognized pathway to advancement. It covers user guides and tutorials, API documentation, architecture documentation, and keeping content current. Tomasz's tutorial belongs to the first category, and his small corrections to stale pages belong to the last. When he believes he meets a role's requirements, he can nominate himself by opening an issue with links to these contributions, and he must still secure the required sponsorship. As a Final SEP, the proposal records the design as accepted and does not reflect later changes.